After a night chasing a failure that appeared once and never returned, a site reliability engineer wants tests whose failures can be replayed and whose reports are short enough to read. Two of the four verification layers in Datadog's Temper, a kernel that checks agent-written specifications before loading them, work this way, according to a July 21, 2026 claude.com article.

Deterministic simulation runs the actual production code path with seeded fault injection, which deliberately introduces drops, delays, reordering and crashes. Because the faults are seeded, a failure reproduces exactly under the same seed.

Randomized property testing runs about a thousand pseudorandom action sequences. When one of them produces a violation, Temper shrinks it to a minimal counterexample. Symbolic reasoning and exhaustive state exploration are the other two layers that every specification must pass.